**Building a roster export per Claude Enterprise group. What order do members come in, and do I get emails or only IDs?**

You get both, sorted oldest first. The Admin API call is `GET /v1/organizations/rbac_groups/{rbac_group_id}/members`, and it needs the `read:rbac_groups` scope. Every entry has `type: "rbac_group_member"` plus `rbac_group_id`, `user_id`, `email` and `created_at`. A Python SDK version of the export:

```python
client = anthropic.Anthropic()

members = client.beta.organization.rbac_groups.members.list(
    "rbac_group_01UvWxYzAbCdEfGhIjKlMn", limit=100
)
for member in members:
    print(f"{member.user_id},{member.email}")
```

The list includes only current members of your enterprise's organizations, which means a page can hold fewer than `limit` entries while `has_more` is still `true`.